A physics tutor who codes in his spare time is building a homework helper on Claude. He has been typing "work through this carefully first" into every prompt, and he would like a setting in the request itself for his `claude-opus-5-5` calls.

The Claude Messages API (`POST /v1/messages`) has a top-level `thinking` parameter. Setting its `type` to `adaptive` selects adaptive thinking, and the API reference's example does this with the model `claude-opus-5-5`:

```json
{
  "max_tokens": 1024,
  "messages": [{"content": "Hello, world", "role": "user"}],
  "model": "claude-opus-5-5",
  "thinking": {"type": "adaptive"}
}
```

The `thinking` object sits beside `model` and `messages`, and in that example `type` is its only field. In the beta reference's sample response, the `usage` object includes `output_tokens_details.thinking_tokens`, which the tutor can log for each call.